Faces, hair, clothing, rooms and small props that drift from one segment to the next can come from describing them in words when a reference image already shows them. The QuickDesign skill (quickdesign plugin, anthropics/claude-plugins-community) marks this prompt as wrong:

```
A young man with messy brown hair, a short beard, wearing a black t-shirt,
in a casual indoor home setting with a ceiling fan, warm interior lighting.
He says: "..."
```

Such prose dilutes the reference anchor. The fix is a short pointer like `@Image1 in the same setting`, where `@Image1` is the first reference image given to Seedance 2.0 Reference-to-Video.